A second `tool_result` for the same call doesn't always carry the outcome. With async tools on the Messages API, supported by Claude Opus 4.8 and newer models, a build that was first answered with `status: "running"` can receive another block with that status:

```json
{ "type": "tool_result", "tool_use_id": "toolu_01", "content": "Compilation is done. Packaging is still running.", "status": "running" }
```

Without the `status` field, this block would be a final result and would end the call. With it, the block is both a late result and a running result, a combination called a progress update.